# Team policy: who edits Claude Tag settings that Terraform manages

This sample policy suits a Claude Enterprise organization that manages Claude's Slack settings with the `anthropic_beta_claude_tag_*` resources in Anthropic's Terraform provider. Those resources call the Claude Tag API, which is in beta and isn't available to other organizations.

## 1. Changes go through the configuration

Edit the Terraform files when a managed channel needs new settings. A change made by hand, outside Terraform, is usually short-lived: the next `terraform apply` undoes most such changes.

## 2. Manual edits are blocked up front

We use Claude Tag read-only mode, which stops most manual edits before they happen. Without it, a colleague could adjust a setting and then lose the work at the next apply. The mode covers most edits, not all, so we still read each plan before applying.

## 3. A team that wants a channel out of Terraform asks for a release

A release ends Terraform's management and keeps the channel in Claude Tag. It has three steps:

1. Replace the channel's resource block with a `removed` block that sets `destroy = false`.
2. Give each of the channel's `anthropic_beta_claude_tag_bundle_target` resources the same replacement.
3. Run `terraform apply`.

Step 2 matters because that resource is what attaches a Claude Tag Bundle. Destroying it detaches the Bundle, so each attachment worth keeping needs a block of its own:

```hcl
removed {
  from = anthropic_beta_claude_tag_slack_channel.sales

  lifecycle {
    destroy = false
  }
}

removed {
  from = anthropic_beta_claude_tag_bundle_target.sales

  lifecycle {
    destroy = false
  }
}
```

Reviewers reject a release that simply deletes the channel's resource block, because destroying that resource removes the channel and permanently deletes its Claude Tag data.